A freelance developer has a client who runs weekly online classes on Zoom and wants each session captured by software, with nobody pressing a button. She uses Claude for planning and wonders whether a ready-made guide exists for this kind of project.

One does. The partner-built Zoom plugin in Anthropic's `anthropics/knowledge-work-plugins` GitHub repository includes a slash workflow called `/build-zoom-bot`. Its purpose is building a Zoom meeting bot, recorder, or real-time media workflow, so a class recorder falls within its scope. The workflow is implemented as a skill, and its file is here:

```
partner-built/zoom-plugin/skills/build-zoom-bot/SKILL.md
```

To use it, she installs the `partner-built/zoom-plugin` directory as a local Claude plugin and then runs `/build-zoom-bot`. The plugin's README summarizes the workflow as "Build bots, recorders, and real-time meeting processors."